`--fork-session` and `/branch` both fork a Claude Code session. A fork copies the conversation history into a new session ID, and the original session is left unchanged. Resuming works differently: `claude --continue` or `claude --resume` keeps the same session ID and appends new messages to the existing conversation.

```
/branch
```